A custom date that the Claude Console won't allow for a new Developer API key, together with a missing **Never** choice, points to a limit at the organization level. The choices are normally 3 hours, 1 day, 7 days, 30 days, a custom date and time, or **Never**. In an organization that caps key lifetimes, neither a preset nor a custom date can run past the cap, and non-expiring keys aren't offered. That cap is called the maximum expiration policy.